# Walkthrough: a large screen and a scaled screenshot

The Anthropic Computer Use Demo, a Docker project in anthropics/claude-quickstarts that lets Claude control a desktop, treats two sizes separately: the size of the screen and the size of the screenshots sent to the model.

**Setting the screen.** The `WIDTH` and `HEIGHT` environment variables control the first. The demo's README shows these flags in a `docker run` command:

```bash
    -e WIDTH=1920 \
    -e HEIGHT=1080 \
```

**Limiting the screenshot.** The README advises against sending screenshots above XGA/WXGA resolution, to avoid image resizing issues. It states that leaving the resizing to the API brings lower model accuracy and slower performance than scaling directly in your own tools. The project's `computer` tool implementation demonstrates how to scale images as well as coordinates from higher resolutions to the suggested ones.

**Tracing one action.** For developers building computer use themselves, the recommendation is XGA, or 1024x768. Consider a hypothetical 2048x1536 display, chosen because each side is exactly twice XGA:

1. The tool captures the 2048x1536 screen.
2. It scales the image down to 1024x768 and sends that version.
3. The model works with the scaled image. Suppose it returns the point (300, 200).
4. The tool maps the point back proportionally, doubling each value to get (600, 400).
5. The action is carried out at (600, 400) on the original display.

Steps 2 through 4 follow the README's advice for higher resolutions: scale down, let the model interact with the scaled version, then map the coordinates back to the original resolution.